A financial research product sends Claude a large set of filings, caches that prompt, and asks for a lengthy analysis. After a slow response paused and was continued, the developer expected a cache read but was billed for a new cache write.

Two Claude API features interact here: prompt caching and Resumable Messages, the beta feature (header `resumption-2026-10-08`) that resumes a turn with further requests. When they are combined, complete blocks up to a cache breakpoint, the marker for where cached content ends, count as cache writes or cache reads.

The surprise comes from timing. A 5-minute cache can expire while a long response is still being generated. The resuming request then writes the prompt to the cache again. For analyses that run long on a 5-minute cache, the developer should budget for a repeated write of the filings instead of assuming that every resuming request reads them.